**We're moving our plugin repo to another GitHub org. Can I just edit `repo` in the config?**

Not if you want users to keep their plugins. In Claude Desktop on 3P, each entry in `allowedPluginMarketplaces` points at a plugin marketplace, a `marketplace.json` catalog that lists plugins. Change that entry's `repo`, `url`, or `path`, and Claude Desktop sees a new marketplace and uninstalls the old one's plugins.

When the new location holds the same marketplace, use the move procedure. Get every device onto Claude Desktop 3.6556.1 or later, keep the marketplace `name` and plugin names identical, and in a single configuration change delete the old entry and add a new one whose `expectedName` equals that `name`, matching letter case. Leave `expectedName` in place afterward.